Justin Dorfman, Open Source Community Manager at Sourcegraph, described the company's community feedback workflow in Anthropic's case study: "All we need to do is choose a Project, upload a PDF, and Claude outputs a structured report in seconds." The output was not sent on unedited. Dorfman said Claude got the report 95% of the way there, after which his team added final refinements and passed it to the product managers. Claude 3.5 Sonnet is the one version he names elsewhere in the study.